Under an hour on a single data-centre GPU was enough to screen 26 public protein sequences against a PD-L1 construct with structure predictors. Anyone planning to repeat such a control run on their own target has that figure as a point of comparison. It is reported for section 1 of the back-tests in Anthropic's Binder Gauntlet guide, part of the `anthropics/life-sciences` repository.